**Q: I've been scripting against Anthropic's platform for a while and already hold an Admin API key. I assume that's enough to list or update federation issuers in the Claude platform's beta organization API?**

No. Admin API keys are not accepted by any federation issuer endpoint in the Claude platform's beta organization API. Create, List, Get, Update and Archive each require an OAuth access token that carries the `org:admin` scope. The read-only calls are included, so even `GET /v1/organizations/federation_issuers` needs that token.

You can obtain such a token from the command `ant auth login --scope org:admin` or from a workload identity federation rule.